**Embedding is available, but the origins didn't get through**

Marisol runs IT for an architecture studio and added the studio's in-house connector to Claude by URL, which makes it a custom connector. Its MCP App should show the studio's floor-plan website in an `<iframe>`, but the plans are missing. She wonders whether her organization has access at all, since embedded sites for custom connectors are available to a limited set of organizations and not in every conversation.

In the browser's developer console she finds a line that begins with `[mcp-ext-apps-host]`, names `frameDomains`, and includes this wording:

```
was opened without the sites its resource declares
```

For a custom connector, that wording means embedded sites are available for the connector in that conversation. The origins either weren't allowed, or they didn't pass Claude's own check. On a custom connector, the user allows origins in a conversation, so Marisol reviews how she answered that request.